If the job sits in a desktop application, the agent needs to see the screen and to click and type on it. Screenshots give Claude the view, and mouse and keyboard control give it the means to act. The tool that provides this is the computer use tool. To run it from Anthropic's Python or TypeScript SDK, use the computer toolset class (beta) with a desktop and a driver that you supply.